The head of customer experience at a regional bike-share operator is writing an internal note on how a feedback plugin handles groups, and she needs the tool names spelled correctly. For Unwrap, the Claude marketplace plugin that searches and analyzes customer feedback, the listing shows six tools with "group" in their names:

```
search_groups
search_actionable_groups
get_group_insights_playbook
prepare_group_build
confirm_group_build
get_group_build_status
```

Two are search tools, `search_groups` and `search_actionable_groups`. One, `get_group_insights_playbook`, refers to a playbook of group insights. The last three share the words "group_build" and are named for preparing a build, confirming it and getting its status. Unwrap's listing names these tools without describing them or defining what a group is, so her note can record the names exactly as shown.